Bringing a session's work into a project yourself is the fallback in Claude Code Projects (public beta) for a session that shows neither **Continue in project** nor **Move to project**. Start a project from scratch or open an existing one. Then do one of two things: describe the session's work in the project conversation, where Claude coordinates the project's tasks, or push the session's branch, add its repository to the project, and tell Claude the branch name.